`ANTHROPIC_BASE_URL`, `ANTHROPIC_API_KEY`, and `ANTHROPIC_AUTH_TOKEN` must be cleared from the terminal before a Docker Compose restore of a self-hosted Claude Managed Agents backup:

```bash
unset ANTHROPIC_BASE_URL ANTHROPIC_API_KEY ANTHROPIC_AUTH_TOKEN
```

If they remain set, Compose hands their values to the server, and the server uses them for model calls. Keep working in the terminal where you ran this, using it for each `docker compose` command of the restore.